**Q: Microsoft Foundry question: which deployment do I point at for standard speed, and which for fast?**

For standard speed on Claude Opus 5.6, use a `claude-opus-5-6` deployment. For fast mode, a developer migrating from Claude Opus 5.5 keeps the existing `claude-opus-5-5-fast` deployment.

Foundry differs from a regular Messages API call, where the `speed` request parameter selects fast mode. On Microsoft Foundry, the deployment that you call sets the speed. An application that moves most of its traffic to Claude Opus 5.6 but still wants fast mode for some requests would therefore use both deployments, and its fast requests would continue to run on Claude Opus 5.5.